# Briefing for Administrators: Claude Code 2.1.128 to 2.1.136

This briefing covers five changes to Claude Code that affect people who manage it for an organization.

**Channels with API keys (2.1.128).** The `--channels` flag began working with console authentication, meaning sign-in by API key. One condition applies: a console organization that has managed settings must set `channelsEnabled: true` to enable it.

**Gateway model discovery (2.1.129).** When `ANTHROPIC_BASE_URL` points at an Anthropic-compatible gateway, the `/model` picker can list models from that gateway's `/v1/models` endpoint. Versions 2.1.126–2.1.128 did this automatically. Version 2.1.129 turned it into an opt-in, enabled with `CLAUDE_CODE_ENABLE_GATEWAY_MODEL_DISCOVERY=1`.

**Sandbox binaries and policy merging (2.1.133).** Two managed settings for Linux and WSL, `sandbox.bwrapPath` and `sandbox.socatPath`, specify custom locations for the bubblewrap and socat binaries. The same release added an admin-tier key, `parentSettingsBehavior`, which takes `'first-wins'` or `'merge'`. It lets admins opt the SDK's `managedSettings`, known as the parent tier, into the policy merge.

**Unconditional blocks in auto mode (2.1.136).** Auto mode evaluates actions with a classifier. The new `settings.autoMode.hard_deny` setting holds classifier rules that block unconditionally, so neither the user's intent nor an allow exception overrides them.

**Session quality survey (2.1.136).** Enterprises that capture survey responses through OpenTelemetry can turn the session quality survey back on with the `CLAUDE_CODE_ENABLE_FEEDBACK_SURVEY_FOR_OTEL` environment variable.